**`hookSpecificOutput` for the PermissionRequest event**

`hookSpecificOutput` is the wrapper object in which a Claude Code `PermissionRequest` hook places its answer to a tool permission request. It holds `hookEventName` set to `"PermissionRequest"` and, nested beside it, the `decision` object. The output below allows the call and uses `updatedInput` to rewrite its command to `npm run lint`:

```json
{
  "hookSpecificOutput": {
    "hookEventName": "PermissionRequest",
    "decision": {
      "behavior": "allow",
      "updatedInput": {
        "command": "npm run lint"
      }
    }
  }
}
```